Two members of an agricultural research team have published their work to the team's Claude organization. One is a quality-control skill that Aisha, the Owner on their Team plan, wants kept on for every member. The other is a plugin for soil-chemistry plots that only some colleagues will use. A skill saves a pipeline for reuse, and a plugin bundles several skills with the connectors they use.

On Team and Enterprise plans, Aisha decides this through **Default access**, which she selects from the menu at the end of each published copy's row in **Organization settings > Plugins**. **Added by default** lets members turn the item off, so it suits the plotting plugin. **Required** keeps the item on, so it suits the quality-control skill. If her settings have one **Plugins & skills** page, the choices are **Installed by default** and **Required**.